**Is Claude Haiku English-only?**

*Someone on my team insists the smaller Claude models only handle English well enough to ship, and that Portuguese needs a special multilingual variant. True?*

No. Multilingual support is available on every Claude model, so you don't need a special variant for Portuguese. Claude Haiku 5.5 has it, as do Claude Sonnet 5.6, Claude Opus 5.6 and Claude Fable 5.2.

Performance does vary by language. On Global-MMLU, a 42-language extension of the MMLU test set, Claude Haiku 5.5 scores 98.1% of its own English score in Brazilian Portuguese and 87.0% in Yoruba (zero-shot, adaptive thinking at `max` effort). Those percentages compare languages within one model and don't rank models. Test the languages that your product needs.